Tomás is organising a city break and has just reserved his flight through Claude. He tries to add the hotel in the same sitting, expecting a bundled deal, and wonders why the two are not handled together.

The LetsFG plugin treats flights and hotels as separate bookings, not a package. After one of them is booked, the other can be booked 24 hours later. The rule works in either order: a flight first and the hotel a day later, or the hotel first and then the flight. Tomás, having booked his flight with LetsFG, would return after 24 hours to book the room. Anyone planning both parts of a trip through LetsFG needs to allow for that gap.